**Where each feature applies: a comparison for Claude Code 2.1.353**

Many changes in version 2.1.353 of Claude Code, Anthropic's agentic coding tool, depend on the provider, the terminal or the operating system.

| Change | Applies to | Off switch |
|---|---|---|
| Fullscreen image thumbnails, click to enlarge | Ghostty, kitty; not third-party providers | `CLAUDE_CODE_IMAGE_THUMBNAILS=0` |
| Fullscreen tooltips with a link's address | Not third-party providers | |
| Hand pointer over buttons and links in fullscreen | Ghostty, kitty, foot; not third-party providers | |
| Dimmed fullscreen transcript behind dialogs such as `/model` | Not third-party providers | `CLAUDE_CODE_DIM_BEHIND_DIALOGS=0` |
| Invisible characters shown as `U+` codes, included in copied text | Not third-party providers | `CLAUDE_CODE_SHOW_HIDDEN_CHARACTERS=0` |

Auto mode, the permission mode that can block commands, has no provider exception for its main change. On every provider it shows Claude the rules in `permissions.deny`, `autoMode.soft_deny` and `autoMode.hard_deny`, so that Claude runs into them less often. The prompt that follows a block carries Claude's description of the command and appears only if auto mode states a reason.

The self-hosted runner's additions are limited by operating system. `claude self-hosted-agent-proxy`, which supports Claude Tag configurations on self-hosted environments, is a Linux public beta. `--hide-token-from-sandbox`, which gives Bash sandbox commands a stand-in for the session token, excludes Windows.

Retirement dates differ by provider too. The release warns that Claude Opus 4.1 was retired on Vertex on September 14, 2026 and retires on Amazon Bedrock on January 8, 2027. Users switch with `/model`.